Marcus works in a monorepo where the payments group has conventions that mean nothing to the web group. He wonders whether guidance stored deep in the tree will be noticed when a pull request touches `services/payments/refund.py`.

Code Review, Claude Code's reviewer for pull requests, gathers project instructions from two places. It reads the `CLAUDE.md` at the repository root, and it reads the `CLAUDE.md` files in the parent directories of each changed file. For his pull request, that covers the root file plus any `CLAUDE.md` in `services/` and `services/payments/`. Marcus can therefore keep the payments conventions in `services/payments/CLAUDE.md`. If the group prefers `AGENTS.md`, that file can go in the same directories, either beside a `CLAUDE.md` or in a directory that has none.